Andre is an Owner at an engineering firm on an Enterprise plan. His researchers want Claude to run analyses on their own laptops, and he wants the prerequisites in place before rollout. The firm keeps **Chat and Cowork unified** off.

That calls for Claude Science (beta), Claude's research tools, in Cowork tasks on members' computers. Before setting it up, Andre checks that Cowork is on. If the following settings appear, they also need to be on:

- **Local tasks**, in **Organization settings > Capabilities**
- **Allow local MCP servers**, in **Organization settings > Connectors**

The second setting reaches beyond Claude Science, because it also lets members run local servers they add themselves. A device policy can override it as well. The Cowork route isn't available with HIPAA compliance enabled or with a customer-managed encryption key for only some workspaces.